**Reference card: limiter type names for Claude workspace overrides**

A limiter type is the quantity that a rate limit caps, such as requests per minute. Claude Platform's Rate Limits API sets workspace values through `POST /v1/organizations/workspaces/{workspace_id}/rate_limits/{rate_limit_id}`, which requires Admin API credentials and is not available on Claude Platform on AWS. The `group.type` of the target rate limit group decides which names can be set.

| Limiter type | Settable on |
|---|---|
| `requests_per_minute` | `model_group`, `batch` |
| `input_tokens_per_minute` | `model_group` |
| `output_tokens_per_minute` | `model_group` |
| `input_tokens_per_minute_cache_aware` | `model_group` |
| `tokens_per_minute` | `model_group` |
| `tokens_per_day` | `model_group` |
| `tool_uses_per_second` | `web_search` |
| `fast_itpmca` | `model_group`, conditionally |
| `fast_otpm` | `model_group`, conditionally |

A `batch` group and a `web_search` group each have exactly one settable type.

**Fast mode rows.** `fast_itpmca` stands for input tokens per minute, cache-aware, and `fast_otpm` stands for output tokens per minute. A model group accepts these two where the list endpoints show them for your organization, so check a list response before using them.

**Clearing.** A `value` of `null` removes an override. Every type in the table can be cleared on any of the three kinds of group.

**Read-only names.** Appearing in a list response doesn't make a type settable. `enqueued_batch_requests` is returned for `batch` groups, yet sending it to the update endpoint produces a 400 error.

**Values.** An integer of zero or more sets the override. A number above the organization's limit for that type is stored, but only the lower of the two is enforced. Compare `value` with `org_limit` in the response to see which one governs.